A museum is digitizing its archive and has several hundred catalog records to check against one another. The developer wrote a script that splits the records into batches, starts one agent per batch and stitches the answers together.

Dynamic workflows in Claude Managed Agents (beta) cover this kind of many-piece job. The agent itself writes a workflow, which is a program that runs many agents in phases and combines what they return. The server executes that program in the background as a workflow run. Meanwhile the agent either continues working or ends its turn.

Because the agents in a run can work simultaneously, the archive check can finish sooner than it would with one agent taking each record in turn. The feature is controlled by the `workflows` setting in a `multiagent` block of type `multiagent_20261001`, a type that is not available on Amazon Bedrock.